**Managed-agent session, PowerPoint not open. Can Market Researcher still give me a slide file?**

Yes, that situation is what pptx-author exists for. This component of the Market Researcher plugin in the Claude marketplace produces a .pptx file, the PowerPoint file format, and saves it on disk. It works headless, which here means it creates the file instead of driving a live PowerPoint document. The listing says pptx-author is intended "for managed-agent sessions with no open Office app," which matches the setup you describe.